A campus that wants to build AI fluency among the people who teach, study, and do research there can find learning material from Anthropic gathered in one place. That material takes three forms: courses, guides, and workflows. Claude Academy groups them under the collection name Claude for higher education, located at academy.claude.com/collections/higher-education.